**OS notification permission and `allow-passthrough` as Claude Code notification checks**

OS notification permission and tmux's `allow-passthrough` option are the two things to check when Claude Code desktop notifications still don't appear after setup. First, confirm in your operating system's settings that the terminal application has permission to send notifications. Second, if Claude Code runs inside tmux, enable passthrough in `~/.tmux.conf`, because by default notifications don't reach the outer terminal:

```bash
set -g allow-passthrough on
```

Apply it with `tmux source-file ~/.tmux.conf` and restart Claude Code. tmux older than 3.3 has no `allow-passthrough` option.